`evaluated_permission` is a field on every `agent.tool_use` and `agent.mcp_tool_use` event in Claude Managed Agents, and it shows what happened to the call: `allow`, `ask` or `deny`. The event usually also carries an `evaluation` object naming the permission policy that produced the result. Under the `auto` policy, where the server evaluates each call, that object includes a `reason_code` as well, such as `indeterminate` or `high_risk`. Only events marked `ask` accept a `user.tool_confirmation`, and confirming any other event returns a 400.